**Two requests to send before a Skill draft is tried out**

"Remove the explanation about what win rate means - Claude already knows that." A message like this cuts needless text from a newly drafted Agent Skill. "Organize this so the table schema is in a separate reference file. We might add more tables later." This one improves how the material is arranged. Both go to Claude A, the instance that wrote the draft, and both come ahead of testing. They illustrate the review for conciseness and the improvement of information architecture.